A Claude Code subagent, a specialized AI assistant that handles one type of task in its own context window, is defined as a Markdown file with YAML frontmatter. You can create one in two ways: describe the subagent to Claude and say where to save it, so that Claude writes the file, or write the file yourself. Two things then govern it. The location of the file determines who the subagent is available to, and the frontmatter determines what it can do.